**Q: So the Bio-Research plugin's intuition pumps session ends with a short written document, not just a conversation. Is that right?**

Right. The Intuition Pumps workflow in the scientific-problem-selection skill of Anthropic's Bio-Research plugin tells Claude to produce a 2-page Problem Ideation Document as its final deliverable. Intuition pumps are the systematic prompts the workflow uses to generate research ideas. Page 1 of the document covers the Core Idea, including the title, question, approach, what's novel and why it matters. Page 2 holds the Critical Analysis, including fixed versus floating parameters, key assumptions with risk levels, alternative approaches, literature context and next steps.